**The `.jsonl` output of a batch in the Claude API**

The results of a batch of Message creation requests in the Claude API arrive as a `.jsonl` file, and they are delivered as a stream. A client obtains that file with a `GET` request to the batch's path followed by `/results`, replacing `{message_batch_id}` with the batch's identifier. The Claude API calls this endpoint Retrieve Message Batch results.

```
GET /v1/messages/batches/{message_batch_id}/results
```